**Ending a pilot of the Office add-in**

A regional bakery chain has finished a trial of Claude in Excel, PowerPoint, Word, and Outlook. Sofia, an Owner of its Claude organization, wants members to stop signing in to that organization from the add-in.

Claude for Microsoft 365 sign-in is controlled by one switch in the Enterprise Admin Console. On claude.ai, Sofia switches to the organization and opens Organization settings, Products, Office Agents. She turns off "Allow sign-in from the Claude add-in" and selects "Save changes". Members then see "Claude isn't available for your organization here", so she warns the help desk to expect that message.

The switch doesn't block other accounts. Whether it is on or off, a member who selects "Log in" can sign in with another paid Claude account or organization, where Sofia's console settings don't apply.